Calibrating effort on Claude Fable 5.2 means finding the level of thinking, tool calls, time, and tokens that a workload needs. Begin with `high`, which is the Claude API default and the point where most of the capability gain has been reached. Then test other levels with your own evals. Wherever results hold at `medium`, move down to it, since `high` costs more tokens and time. Above `high`, improvements are uneven and depend on the task.